The action-creator skill in the email-agent demo of Anthropic's claude-agent-sdk-demos repository describes four common patterns for actions, the email operations a user triggers with one click in chat. The first sends an email to a specific recipient. The second is a bulk email operation applied to each result of a search. The third is AI-powered email processing. The fourth is email forwarding with enhancement, which sends a forward that includes an AI analysis and then labels the original.